**Teammate mode `in-process` as a fix for the deny rule error**

The **Teammate mode** row in Claude Code's `/config` offers a way around the error `cannot be handed to a teammate intact`, which stops a split-pane agent team teammate from starting. In the lead session, run `/config` and set **Teammate mode** to `in-process`. If the row says `overridden` and already shows `in-process`, cycle through the values until you return to it. Then ask Claude to start the teammate again. An in-process teammate runs under the lead's live deny rules.